**Short chats get verdicts, but long ones with big attachments fail. Where should I look first?**

*Our Inference hooks handler is a small Express app behind nginx, both on stock settings.*

Check the body size limit at both layers. Anthropic sends your AI security server the whole transcript, untruncated, and an Inference hooks request body can be as large as 64 MiB. The stock settings are far below that:

| Setting | Default limit |
| --- | --- |
| nginx `client_max_body_size` | 1 MB |
| Express `express.json()` | 100 kB |

A long conversation with large attachments can pass either limit. Anthropic treats the rejected body as a webhook failure, and under **Allow the request** failure handling the prompt then reaches the model uninspected. Raise both limits. Inference hooks are offered only to Claude Enterprise organizations.